Six categories organize the work that a jump between Zoom SDK versions can demand. Changes may affect the auth/token contract, API names or signatures, initialization and lifecycle, or event payloads and callbacks. There may also be build, dependency or runtime requirements, and features may be removed or deprecated. Classifying actions under these headings for every hop (each version jump) is a step of the SDK Upgrade Workflow in the Zoom plugin for Claude.